**Claude Code managed settings can replace Claude Desktop's policy**

Claude Code managed settings are a second place, besides Claude Desktop's own configuration, where an administrator can set certain keys, for example `disableDesktopLocalSessions`, which turns off Code sessions that run on the device. Using them carries a risk. New Claude Code managed settings can take the place of Claude Desktop's policy, and the sandbox is part of what can be replaced.